Eleven named tools make up the set an AI assistant gets for working with Dataverse data. Three have "record" in their names: `create_record`, `update_record`, and `delete_record`. Five refer to tables: `list_tables`, `describe_table`, `create_table`, `update_table`, and `delete_table`. The remaining three are `read_query`, `search`, and `fetch`. All of them appear in the tool list of the Microsoft Dataverse connector, which the claude.com marketplace lists as connecting AI assistants, including Claude, to Microsoft Dataverse.